# Troubleshooting Offer Packages in Claude Cowork

An offer package built in Claude Cowork consists of a candidate email, a filled offer, and an HTML deck. The working folder is the folder on your machine that you gave Claude access to in the Claude desktop app.

**The offer or deck doesn't quote our actual terms.** Check that the offer letter template, comp approval, benefits one-pager, and candidate summary are all in the working folder and that Claude has access to it. Claude reads the terms from those files.

**I can't find the outputs.** Look in the working folder. The email draft, filled offer, and deck land next to your input files.

**The email and the deck show different start dates.** Request all three artifacts in a single prompt. Writing them together is what keeps title, numbers, and start date aligned.

**The deck feels generic.** Ask for content about the person, for instance "why we're excited about them." That wording pulls details from the candidate summary, so the call opens on the candidate's strengths.

**The voice isn't ours, or I don't know what to check.** Drop an example you like into the folder so Claude follows your structure and voice. Adding "flag anything you're not confident about" shows you where to start reviewing.

**My scheduled run couldn't reach the hiring folder.** A scheduled task, created by asking Claude or through Scheduled in the sidebar, can run an offer skill such as `/offer-package` on weekday mornings. When it uses a folder on your computer, that computer has to stay on and awake with the Claude desktop app open, or Claude cannot access the folder.